**How do we audit the retention setup on our two end-customer workspaces before go-live?**

Look at it directly, because a wrong retention setting doesn't return an error. An organization admin opens the Data retention page in the Claude Console at platform.claude.com/data-controls/retention. If a dropdown menu appears at the top, the admin selects each workspace in turn.

The workspace for end customers who aren't eligible for zero data retention (ZDR) must show standard (30-day) data retention. The workspace for eligible end customers must not. If the eligible workspace does show standard retention, contact your Anthropic account team. This check applies on the Claude API, Claude Platform on AWS, and Claude Models on Google Cloud (Anthropic managed).